Repeatedly asking a Claude Managed Agents (beta) session for its events is polling, done with ListEvents (`GET /v1/sessions/{session_id}/events`). A client that would rather receive events over server-sent events (SSE) opens `GET /v1/sessions/{session_id}/events/stream`, which is StreamEvents. Replies do not go back over that stream: a tool result or a user message is posted with SendEvents (`POST /v1/sessions/{session_id}/events`). Python and TypeScript name the streaming method `client.beta.sessions.events.stream`, whereas Go names it `client.Beta.Sessions.Events.StreamEvents` and not `Stream`.